`session_thread_id` is the field for telling a workflow run thread's status events from the primary thread's in Claude Managed Agents (beta). It is needed because a dynamic workflow thread's lifecycle events, `session.thread_created` and the `session.thread_status_*` events, are cross-posted to the primary thread. The thread's message events are not cross-posted. Its thread webhooks are sent as well, as they are for any child thread.